**`anthropic.AnthropicBetaMCPClient2025_11_20`: where it is placed**

This constant from the Anthropic Go SDK switches on the Claude API's MCP connector beta, the feature that lets Claude use tools on an MCP server. It is an element of the `Betas` slice on `anthropic.BetaMessageNewParams`, and that struct is sent with `client.Beta.Messages.New`. The request also needs `MCPServers` and a matching toolset.

```go
client.Beta.Messages.New(ctx, anthropic.BetaMessageNewParams{
    Model:     "claude-opus-5-6",
    MaxTokens: 16000,
    Betas:     []anthropic.AnthropicBeta{anthropic.AnthropicBetaMCPClient2025_11_20},
    // MCPServers, Tools, Messages
})
```